Eager to tidy up, an admin at a catering company wants to retire the outgoing signing authority as soon as its successor appears in the list. Her booking tools run through a Claude Enterprise MCP tunnel with several installs, and one of them may still be serving the old certificate.

Revocation takes effect at once. Any install that still relies on a revoked certificate authority (CA) starts failing requests immediately, and keeps failing until an Owner adds that CA again or the team replaces it. Revoking therefore waits for two things: every install serves the new certificate, and a tool call through the tunnel passes. Then an Owner opens the tunnel's page under **Organization settings > Tunnels** in claude.ai and, under **Certificates**, revokes the CA whose fingerprint matches the old one recorded at the start.